**We page an engineer whenever a fallback credit doesn't apply. Some nights there's clearly nothing they can do. Which cases can we silence?**

Three outcome reasons for Claude's fallback credit (beta) leave no fix.

`expired` means that 5 minutes have passed since the refusal, or that a single-use token from a message thread can't be used. Redemption is no longer possible.

`reprice_unavailable` and `not_enabled` both mean that the request was served without a credit. There is nothing to change in the request. These two appear in either redemption mode, so `strict` callers can see them as well as `best_effort` callers.

Other reasons, such as `body_mismatch`, `invalid_target_model` and `temporarily_unavailable`, do have a remedy while the 5 minutes last.